# How to change web domain lists on an existing Managed Agents session

In Claude Managed Agents (beta, header `managed-agents-2026-04-01`), the `allowed_domains` and `blocked_domains` lists control which hosts `web_search` and `web_fetch` can or cannot reach. You do not need a new session to change them.

## Make the change

1. Confirm that the session is idle.
2. Update the session's tools with the new lists. The API validates these settings when a session update supplies `tools`.
3. Continue the session. The new lists hold for the rest of it.

## Know what changes in a multiagent session

Every thread picks up the new lists from its next turn. The effect depends on the kind of entry in the `predefined_agents` list of `subagents`.

A listed agent with its own definition keeps its own lists exactly as that definition set them when the session was created. The update changes the session agent's lists, which also bind the listed agent. Suppose a listed agent allows only `docs.example.com`, and you add `example.org` to the session's `allowed_domains`. That agent still cannot reach `example.org`, because its own list does not cover the host.

A `{"type": "self"}` entry has no web settings to keep. It tracks the current settings of the session's agent, so it gains `example.org` in the same scenario.

## Use the same update to recover from an error

A web tool setting that was accepted earlier can be invalid by the time the session first initializes the tool, which produces a `session.error` event. Recovery starts with the same tools update, used to fix the setting. Then update the agent as well, since new sessions need the corrected configuration, and send a new `user.message` to get the session moving again.